**Q: We use Claude Tag in Slack. I had Claude read a thread in another channel for background, and it never posted there. If people add news to that thread, does our conversation miss it?**

It doesn't have to. The Claude Code 2.1.288 release notes, dated October 2, 2026, listed a Claude Tag improvement for this case: Claude also follows a related Slack thread in another channel that it only read. Updates posted there reach the conversation that depends on them.

In your example, having only read the other channel's thread doesn't keep Claude from following it. When that related thread gets an update, the update can reach the conversation where you're working with Claude.